**Handover memo: bringing Console-made WIF resources under code**

You are inheriting our Workload Identity Federation (WIF) setup on Claude Platform. Until now, every issuer, service account and rule was made by hand with the **Connect workload** wizard in the Claude Console. Please don't rebuild them. List what exists through the Claude Admin API and import it into our infrastructure-as-code state.

My prototype is in Python:

```python
import anthropic

client = anthropic.Anthropic()

accounts = client.organization.service_accounts.list(limit=20)
issuers = client.organization.federation.issuers.list(limit=20)

for item in accounts:
    print(f"{item.id}: {item.name}")
for item in issuers:
    print(f"{item.id}: {item.name}")
```

The constructor is empty on purpose. At my terminal the SDK sends the access token held in `ANTHROPIC_AUTH_TOKEN`, as the `ant` CLI does. In CI, both perform the federation token exchange themselves, provided `ANTHROPIC_API_KEY` and `ANTHROPIC_AUTH_TOKEN` are unset, since those take precedence over federation. A curl job differs: it mints its own token and stores it in `ANTHROPIC_AUTH_TOKEN`.

Port the script to whichever language you prefer. In Go or C#, look for `client.Organization.ServiceAccounts`, `client.Organization.Federation.Issuers` and `client.Organization.Federation.Rules`. Java has `client.organization().serviceAccounts()`, Rust has `client.organization().service_accounts()`, and both use `client.organization().federation().issuers()` and `client.organization().federation().rules()`. PHP writes `$client->organization->serviceAccounts`, `$client->organization->federation->issuers` and `$client->organization->federation->rules`. TypeScript's service-account accessor is `client.organization.serviceAccounts`.

For leftovers, the Python accessors for accounts and issuers offer `.archive("svac_...")` and `.archive("fdis_...")`, each returning the object with `archived_at`. A federated token acts as a service account and cannot perform every operation that a user's token can.